**I'm about to have Claude turn my personal benchmark into a skill. What should I ask for so it doesn't stop and question me on every run?**

Tell Claude to place the five inputs and the passing criteria inside the skill word for word, and to show you the skill once it's saved. Claude Academy's beta course "AI Fluency for Scientists" uses this prompt, sent in the same chat where the benchmark was drafted:

```
Save this as a skill so that when I say “run my benchmark,” you answer all five items, grade each one, and give me a table of pass or fail with the reason. Put the five inputs and the passing criteria inside the skill, word for word, so that it runs without asking me anything. Then show me the skill.
```